**Q: Can Claude make an account plan from our CRM?**

Yes, once you have given Claude access to your sales tools. That access comes through connectors, which link Claude to apps your team already uses, including the CRM. Claude can then build decks and documents from your CRM data. An account plan is one example. A territory review is another, and so is a customer one-pager, which is a designed page for the customer made from the same account facts with internal numbers left out. If you keep files such as stage definitions and past decks in a Claude project, a saved set of files and instructions, chats started there use that account history too.